**Decision guide: does Reddit MCP Buddy fit the job?**

Reddit MCP Buddy, a plugin in the Claude marketplace on claude.com, is for browsing Reddit directly in Claude Desktop. Four checks against its listing show whether it suits a given project.

**Where will the work happen?** The listing names Claude Desktop as the place where the plugin is used. There, it supports searching posts, analyzing users and exploring communities.

**Which operating system is in use?** The plugin is described as cross-platform. Windows, macOS and Linux are the three systems named.

**Is the task one that the listing recommends?** Under "Perfect for," five uses appear:

- market research and trend analysis
- community sentiment monitoring
- content discovery and curation
- user behavior analysis
- real-time discussion tracking

A project to follow how a community feels about a topic falls under sentiment monitoring. A project to gather posts worth sharing falls under content discovery and curation.

**How many requests will it take?** The listing calls the plugin rate limit optimized and gives a ceiling of up to 100 requests per minute. That number applies with authentication, so a plan that depends on reaching it also depends on authenticating. A plan that needs more than 100 requests per minute exceeds the figure that the listing states.